**Avoiding a 400 with the wait tool or running tool results**

On the Claude API, a request gets a 400 if it sends the `wait_20261101` tool, a `tool_result` with `status` set to `running`, or later results for the same tool call to a model that does not accept them. These features are together called async tools. An application can verify support ahead of time in the beta `GET /v1/models` response by reading `capabilities.async_tools.supported` for the chosen model.